**Should Claude attach its evidence while it writes, or go back and check afterward? I've seen both suggested and can't tell which is right.**

Both are valid ways to use citations against hallucinations, meaning output that is false or inconsistent with the context. In the first, you ask Claude to cite quotes and sources for each claim it makes, which leaves you with an auditable response. In the second, Claude generates the response and then verifies each claim by finding a quote that supports it. The second approach comes with a firm rule: when Claude can't find a supporting quote, it must retract the claim. Choose the first when a reviewer needs a trail to follow, and the second when you want unsupported statements withdrawn. Neither guarantees accuracy, so critical information still needs validation.